**How do I permanently disable Claude Code continuing by itself after a usage limit?**

*And why does `/config autoContinueAtUsageLimit=true` not switch it back on?*

Open `/config` and turn off **Continue automatically at usage limit**, or set `autoContinueAtUsageLimit` to `false` in your user settings. The one-line form works as well, including with `-p`:

```text
/config autoContinueAtUsageLimit=false
```

That `key=value` shortcut goes only one way for this setting. It can turn automatic continue off but can't turn it back on, because the setting grants unattended execution: when it's on, Claude Code resumes your task by itself once a claude.ai usage limit resets.